**`::withCredentials()` on the Foundry client**

For `Anthropic\Foundry\Client`, the static `::withCredentials()` method is the constructor to call. It yields the client that the Anthropic PHP SDK provides for using Claude on Microsoft Foundry. A constructor with the same name also exists on `Anthropic\Bedrock\Client`, so the namespace decides which platform the client targets. The comment below marks where the arguments go.

```php
$client = \Anthropic\Foundry\Client::withCredentials(/* ... */);
```